A change-of-control clause that Luminance or Kira flags is not necessarily triggered by the deal, and a triggered clause is not necessarily material. Three columns keep those numbers apart for each clause type, such as change of control and assignment: `Docs flagged`, `After judgment layer` and `Material`. In the change-of-control row, the middle column counts clauses actually triggered by the deal structure, while the last counts those above the materiality threshold. These columns form the Results table in the summary template of `ai-tool-handoff`, a skill in the corporate-legal plugin of Anthropic's claude-for-legal repository.